Multiagent delegation in Claude Managed Agents (beta), where a coordinator agent spawns subagents within one session, fits three kinds of work. The first is research across several sources in parallel. The second is reading large amounts of material that would otherwise fill the coordinator's context. The third is dividing a job among specialists with narrow prompts and tool sets, in place of one agent that carries every tool. A small single-step task is a poor fit, since each delegation adds a round-trip and a re-briefing of the subagent.